**Q: Our team picked an active drug as the comparator instead of placebo. Where do we defend that choice in the NIH/FDA template from the anthropics/healthcare clinical-trial-protocol skill, and what else belongs there?**

That argument goes in Section 4.2, Scientific Rationale for Study Design. The template asks there for the rationale behind the type and selection of control, and its examples are placebo, active drug, dose-response and historical controls. The same subsection wants the rationale for the study design, such as choosing non-inferiority as opposed to superiority. It also asks you to discuss known or potential problems associated with the chosen control group, in light of the specific disease and the intervention(s) being studied.